A quality engineer at an online furniture retailer is puzzled. He used to check an AI feature by reading one answer to one prompt. Now the company's returns assistant looks up orders and policy text before replying, and he cannot see why judging it has become so much harder.

Anthropic explains this in its description of the webinar "Evals for AI Agents: How Product Builders Get the Most Out of Every New Model". The hard part, it says, is that the products people are shipping now aren't single prompts. They are agents, which call tools, retrieve context and take several steps before a customer sees any output, "with a different way to fail at each step." For the engineer, the order lookup, the policy retrieval and the final reply are each a separate place where something can go wrong. The webinar shows how teams evaluate such agents end to end.